Step 3 of send mode in the ip-legal `cease-desist` skill (Anthropic's claude-for-legal repository) identifies the relationship between the sender and the recipient. Direct or adjacent competitors get the standard posture, as do strangers or random infringers. For a reseller or channel partner, the tone adjusts and the soft-letter path is considered. For a former licensee, ex-employee or former partner, contract provisions likely apply and are cited. A current customer or partner triggers automatic escalation per the practice profile, flagged before drafting. The answer changes tone, approver and whether to draft at all without escalation.